**If a thread inside a workflow run needs a tool approval, will it reach the main stream, or must I subscribe to every run thread? (Claude Managed Agents)**

It reaches the main one. The server cross-posts a run thread's tool calls that need your client to the primary stream, `/v1/sessions/{session_id}/events/stream`, as it does for any child thread.

That stream also gets each run thread's lifecycle events: `session.thread_created` with the run's `workflow_run_id`, plus `session.thread_status_running`, `session.thread_status_idle` and `session.thread_status_terminated`. The `workflow_run.*` run events arrive there too.

What stays off it is the run thread's prompt. That `agent.thread_message_received` event remains on the thread's own stream, so you'd read the thread directly to see it. All of this is part of the Managed Agents beta.